**Decision guide: plain scope, `:admin` scope, or both, in Zoom Docs and Marketplace**

The Zoom plugin for Claude in Anthropic's knowledge-work-plugins repository records, in `granular-scopes.md`, the granular OAuth scopes for each Zoom API endpoint. Some endpoints list a plain scope, some list one with the `:admin` suffix, and some list both. The questions below sort common cases.

**Is the call a Zoom Docs File Management call?** Both forms are listed. The plain names are `docs:write:file` to create a file, `docs:update:file` to modify metadata, `docs:read:file` to get metadata, `docs:read:list_children` to list a file's children and `docs:delete:file` to delete a file. Each has an `:admin` twin.

**Is it a Docs upload or import?** Both forms appear here too: `docs:write:file_uploads` for a file upload meant for docs import or attachments, `docs:write:import` for a new file made by import, and `docs:read:import` for import status, each also with `:admin`.

**Is it a Marketplace lookup of app information, user entitlements or a user's custom field values?** These list both forms, built on `marketplace:read:app`, `marketplace:read:list_user_entitlements` and `marketplace:read:custom_fields` respectively.

**Is it listing apps, reading API call logs or generating a Zoom App Deeplink?** Only `:admin` scopes are listed: `marketplace:read:list_apps:admin`, `marketplace:read:list_api_logs:admin` and `marketplace:write:app_deeplink:admin`.

**Is it rotating a client secret or sending app notifications?** Only plain scopes are listed, namely `marketplace:update:client_secret` for the rotation and `marketplace:write:notifications` for the notifications.